**Writing a runbook for on-call. Our Claude Enterprise MCP tunnel runs on Docker Compose with extra hosts. What's the manual renewal step for the server cert?**

For a certificate issued by the tunnel's setup component, the runbook step is this command, run from the install's deployment directory on the first host:

```bash
docker compose run --rm -T setup renew-cert --output=dir:/data --renew-before=720h
```

State clearly that it runs on the first host only. Added hosts get their certificate by copying, so nobody should renew on them; after the first host renews, copy the new certificate to each added host. If your team issues the certificate itself, this command doesn't apply, and you renew your own certificate instead.